**Q: I'm tidying my home directory. `~/.claude/projects/` and `~/.claude/history.jsonl` both look like old logs. Is there any downside to deleting them?**

Both back features you may use. Deleting `~/.claude/projects/` removes Claude Code's ability to resume, continue, and rewind past sessions, and it also loses auto memory for every project, not only the one you are thinking of.

Deleting `~/.claude/history.jsonl`, the record of prompts you've typed, loses three things: up-arrow prompt recall, `Ctrl+R` history search, and `!` shell-command completion.

If your goal is to clear one project, `claude purge` with that project's path is narrower. It deletes that project's transcripts and auto memory and filters only its matching prompt lines out of `history.jsonl`.